**We run our own workers for Claude Managed Agents with async tools. When the server closes a call, say after I interrupt the agent, I treat that as a cancel: the command will never execute. Right?**

Not in a self-hosted sandbox. A closed call is one for which the server wrote an error result (`is_error` set to `true`), as it does for a script's open calls when it ends the script. That result doesn't guarantee that the work is blocked on your side. A worker can still run the closed call, for instance the next time it claims the session.

If an action must not happen in a self-hosted sandbox, closing the call isn't a dependable way to prevent it. Managed Agents is in beta, under the header `managed-agents-2026-04-01`.